**Q: If one of my skill files is too large for the server to examine, will the plugin default to `contained`? Asking about `reach` in the Plugins API.**

It won't. `reach` is the Plugin object's classification of how far the served version reaches, and an unreadable file never earns the `contained` label. Suppose the frontmatter or text of a skill, command or other Markdown file could change the value, but it could not be read or was past a size limit. The Plugins API, which is available to Claude Enterprise organizations only, then reports the version as `null` (not classified) or `privileged`.

The version can still be `remote` if something else it declares, such as an MCP server or a CLI, makes it `remote`.